A Privacy Preferences Policy Control (PPPC) profile that granted access to the Claude Science desktop app on a Mac needed an additional entry for copies opening in their own window. macOS saw the browser-tab version and the own-window version as two separate apps, since the windowed one carried its own bundle identifier. The identifier to add to each such profile was `com.anthropic.claudescience`. This concerns the standalone desktop app, which has since closed.